**Q: I asked the Claude Enterprise per-user cost report for 09:20 to 17:45 UTC with no bucketing, expecting minute precision. The numbers look like they cover a slightly different window. Why?**

When you leave out `bucket_width`, the optional time-bucket parameter of the legacy `GET /v1/organizations/analytics/user_cost_report` endpoint, each row aggregates the whole requested range, and both `starting_at` and `ending_at` are rounded down to the hour. This request:

```
GET /v1/organizations/analytics/user_cost_report?starting_at=2026-03-02T09:20:00Z&ending_at=2026-03-02T17:45:00Z
```

is therefore aggregated from 09:00 up to 17:00. For rows split by time, set `bucket_width` to `1d`, `1h` or `1m`. That makes `ending_at` required, and `1m` allows at most 24 hours. The endpoint needs a Claude Enterprise plan and the `read:analytics` scope.